For a plant-care app, a developer wrote a settings toggle labeled "quick answers" that was meant to make the model skip its reasoning step and reply straight away. With Claude Fable 5.2 (`claude-fable-5-2`) as the backend, the developer searches for the switch that the toggle should flip and finds nothing.

No such switch exists on this model. Claude Fable 5.2 uses adaptive thinking, in which the model decides how much to think, and it is always on. It can't be turned off, and it is the only thinking mode the model has. Extended thinking, the manual `budget_tokens` mode, belongs to earlier models. The toggle therefore can't disable reasoning on Claude Fable 5.2. What the app can do is steer thinking depth with the effort parameter, whose default on the Claude API for this model is `high`.